A telecom company's SMS auto-responder was built and tested on Claude Opus 4.6 with no reasoning step. It is moving from the Claude API to Google Cloud, and the team wants to know whether that behavior carries over.

It does. One list of models can turn off thinking through the Messages API on the Claude API, Amazon Bedrock (bedrock-runtime), Claude Platform on AWS, Claude Models on Google Cloud (Anthropic managed and Google managed), and Microsoft Foundry (hosted on Anthropic):

- Claude Opus 4.8, Opus 4.7, Opus 4.6 and Opus 4.5
- Claude Sonnet 5 and Sonnet 4.6
- Claude Haiku 4.5
- Claude Opus 5 and Haiku 5.5, using `disabled`, at `high` effort or lower only
- Claude Sonnet 5.5, using `between_tools`, at `high` effort or lower only

The request sets `thinking.type` to the value that the model accepts.